**Computer use looks like it can do anything on my Mac. Do I still need Claude Code's other features, or does it replace them?**

They cover different needs. Claude in Chrome provides browser automation for web-based tasks. MCP connects Claude to structured tools and APIs. Sandboxing isolates the filesystem and network access of Claude's Bash tool. Computer use, where Claude clicks and types on your screen, is the broadest and slowest option, so Claude tries an MCP server, Bash or Claude in Chrome first when one applies and is set up. Screen control is reserved for native apps, simulators and tools without an API. Unlike the sandboxed Bash tool, computer use runs on your actual desktop with access to the apps you approve.